A winery's importer for Claude Enterprise cloud sessions crashes with a unique-key error in its database. The same session ID arrived twice within one run, and again the following morning.

Repeats are expected when polling the Compliance API remote session list (`GET /v1/compliance/apps/sessions/remote`) with `order_by=updated_at`. Runs overlap because each one starts about 2 hours before the last completed run started, so sessions come back more than once. A single run can also repeat a session that is active while the run is paging.

The importer should make three changes:

1. Deduplicate sessions on `id`, keeping the latest entry.
2. Fetch the transcript again from `GET /v1/compliance/apps/sessions/remote/{session_id}/messages`, even when `updated_at` has not changed.
3. Deduplicate the transcript's messages on their own `id`.

Replacing plain inserts with update-or-insert logic keyed on those IDs removes the crash.